Anthropic turns down a bucket registration that identifies the Google Cloud project by its ID. If you are setting up customer-owned storage for Enterprise Frontier Safeguards (beta) through the Admin API, look up the numeric identifier instead and quote it: `"123456789012"` is the right form, while `acme-claude-storage` is refused. That string goes in `provider_config.project_number` of the External Storage, the record Anthropic holds for your bucket. Google Cloud itself is selected by setting `provider_config.type` to `gcp`.